An office manager thinks his team may drop a scheduling service next year and wants to know how leaving works. Legal's review mentions "Auto-renewal with 60-day notice" and "Data deletion within 30 days of termination." The translation table in the stakeholder-summary skill, part of the commercial-legal plugin in Anthropic's claude-for-legal repository, gives Claude everyday versions of both findings.

For the renewal clause, the wording is: "This renews automatically every year. To cancel, we have to tell them two months before the renewal date." For the deletion clause, it is: "When we cancel, they delete our data within a month. Export anything you need before then." From these the office manager gets two practical deadlines: notice to the vendor two months ahead of renewal, and any data export finished before the vendor deletes it.